**Change review: a proposal to end Anthropic's access to an EFS bucket**

A teammate wants to stop Anthropic from reaching the Amazon S3 bucket used for Enterprise Frontier Safeguards (EFS) on Claude Platform. The proposal runs a plain `terraform destroy` and, if that fails, deletes the key and bucket blocks from the Terraform file.

**Comment 1.** The plain destroy will be refused. The key, the bucket, its settings and its policy carry `prevent_destroy`, so Terraform rejects plans that delete or replace them while their blocks remain in the file.

**Comment 2.** The fallback is destructive. Once a block is removed, the next apply destroys the resource it described. To keep resources while dropping them from Terraform's management, run `terraform state rm` on each one first.

**Comment 3.** Ending access takes only the removal of the seven roles and their policies. Read "Stop using your bucket" in Anthropic's documentation, then run this with the original region and values:

```bash
AWS_REGION=us-east-1 terraform destroy "-target=aws_iam_role.anthropic" \
  "-target=aws_iam_role.transcripts_and_review" \
  -var "bucket_name=<bucket name>" -var "organization_id=<organization id>" \
  -var "region=us-east-1"
```

Warnings about `-target` are expected.

**Comment 4.** If the bucket serves one customer of a company that offers Claude to its customers, it was applied with `user_profile_id`, the `uprof_` value that restricts the roles to Anthropic's calls for that customer instead of the whole organization. Pass it here too. In that arrangement the company registered the bucket and pressed "Test setup", having received the account ID, bucket name and region beforehand and word of completion afterwards, so questions go to that company.

**Comment 5.** The bucket, lifecycle rules and key survive. Transcripts and review files continue to expire, while retained data remains until you delete it. Applying again with identical values brings the roles back.